**`print()` on a stdio MCP server**

`print()` in Python writes to standard output, and on a stdio MCP server that channel is reserved: only MCP messages can go there. A stdio server is a local program that an app such as Claude Code starts and talks to through standard input and output. Its standard output flows to the app and not to the developer's terminal, so printed text usually goes unseen:

```python
# Inside a tool:
print("Searching rooms")  # doesn't show up while the server runs
```